An aquarium-supply shop plans an agent that visits manufacturers' sites and checks filter and heater specifications. The developer has chosen Managed Agents and must now pick where to run it. The shop has accounts with several cloud vendors.

Reading those pages is the job of the web fetch tool, which retrieves full webpages and PDFs. With Managed Agents it is available for all models on three platforms:

- the Claude API
- Claude Platform on AWS
- Claude Models on Google Cloud (Anthropic managed)

Microsoft Foundry lists web fetch only for the Messages API, both for deployments hosted on Azure and for those hosted on Anthropic.

In Managed Agents, web fetch belongs to the agent toolset and is on by default once the toolset is added. Domain lists (with no paths) and `max_content_tokens` go on the toolset's `web_fetch` entry; `max_uses`, `citations` and `cache_control` are not available.